**How do you know a grant is ready for agents to depend on?**

Four sessions answer it, one that should succeed and three where access should be absent or limited. Begin with the permitted agent and just the grant's vault, remove the vault for the second run, switch to an agent the authorization server has never allowed, and finish by requesting a real scope that the permitted agent is denied. If anything goes wrong, correct it, pause 5 minutes, and start over from the first run with fresh sessions. This is the verification routine for workload authorization grants, a beta feature of self-hosted Claude Managed Agents.